Copying a successful AI pilot is not enough to scale it, because scaling also depends on building capability at all levels of an organization. For that reason, training should be treated as a strategic chance to upskill employees instead of being handled as "checkbox compliance." This position is Anthropic's, stated in the "Scale impact" step of its Enterprise AI Transformation Guide.